# Postmortem: a turn counter in the system prompt broke our Claude Fable 5.2 rollout

**What happened.** Our trip-planning assistant calls the Messages API and assembles `messages` in its own code. After we pointed it at `claude-fable-5-2`, follow-up turns that sent thinking blocks back began returning 400 errors. The retry wrapper resent each request unchanged, and each retry failed.

**Cause.** We rewrote the `system` prompt on every request to include the current turn number. Claude Fable 5.2 ties each `thinking` block to the `system` prompt, `tools` and messages ahead of it. Returning a block after any of those has changed fails the prefix check, and an identical body can't pass on a second attempt.

**Mitigation.** We set `prefix_mismatch_behavior` to `"drop_block"` and added the `thinking-binding-controls-2026-08-01` beta header it depends on. Requests went through, minus the reasoning in the affected blocks. Because dropped blocks can push output tokens up, we kept this only until the fix shipped, then returned to the default, `"error"`: in our service a mismatch always signals a bug.

**Fix.**
- `system` and `tools` are set once per session, and history only grows.
- Changes to instructions or tools go out as mid-conversation system messages, after confirming that our platform offers them.
- Long conversations are trimmed by server-side compaction or context editing, never by rewriting old turns.

**Why staging missed it.** The prototype was built on the Claude Agent SDK. When the Agent SDK, Claude Code, claude.ai or Claude Managed Agents manages the history, nothing has to change, so the prototype never failed.

**Prevention.** Any code of ours that builds `messages` now runs the prefix check test against `claude-fable-5-2` before it receives production traffic, whether it comes from Claude Fable 5 or Claude Opus 5.5.